"Mass: lower is better, so a 0.351 kg variant scores higher than a 0.418 kg one on this criterion." A statement like this is expected for every criterion in a trade study, obvious ones included, before any weighted total is computed. Each criterion falls on one of two sides: higher is better (demonstrated margin, first-pass yield, stiffness) or lower is better (defect rate, lead time, cost, mass). The requirement to declare this direction up front is given to Claude by the trade-study-report skill in Anthropic's Claude for Manufacturing plugin.